The volunteer-rota assistant for a food bank produces sensible shift swaps, but only as text. Its developer then logs in to the scheduling service and makes every change by hand. That service happens to offer a remote MCP server, and she has its address.

In the Claude Console's builder for Claude Managed Agents, two fields close the gap. Under **MCP servers**, she adds the remote server by its URL and authenticates the agent, which lets it take action on her behalf. Under **Tools**, the agent's capabilities are extended with MCP tools, and a pre-built agent toolset is available in the same field, so the agent can have both.

A test session in the Console's inline session runner shows whether this tool selection behaves as intended. The builder is in beta on every model; Managed Agents is in beta on the Claude API and Claude Platform on AWS.